**Q: I've written MCP servers before but never shipped one for Claude Desktop. What's the path from code to coworkers using it?**

Package it as a desktop extension, which is a local MCP server bundled with MCPB (MCP Bundles) that runs on the user's device inside the Claude desktop app. Authoring one takes four stages, in this order:

1. Build your MCP server.
2. Bundle it with MCPB.
3. Test it locally.
4. Deploy it to your organization.

The MCPB documentation lives at github.com/modelcontextprotocol/mcpb, and the Claude guide "Build a desktop extension with MCPB" covers the process too. On Team and Enterprise plans, the organization can upload the finished extension so that members install it from the extension directory in the desktop app.